**Pointing Claude Code at Google-operated Claude models**

A developer whose company buys Claude through the Google managed service on Google Cloud connects Claude Code from its login menu. That menu appears as the login prompt after running `claude`, and `/login` opens it for a user who is signed in already. The first choice to make is 3rd-party platform. The platform is now called Agent Platform, but the prompt keeps its older name, so the second choice to make is Google Vertex AI.